At a consulting firm, offices in three cities use different proxies, and the network team already maintains a script file that picks the right one for each request. The desktop lead wants Claude's app to follow that file instead of a single fixed address.

Claude Desktop on 3P, the third-party deployment, supports this through the managed-configuration key `egressProxyPacUrl`, shown as Proxy auto-config (PAC) URL. It is a string, available since version 1.44121.1, that holds the URL of a PAC file, and the file decides the proxy per request. The key is set in an MDM profile or the local configuration file.

If an older profile still sets `egressProxyUrl`, the single-proxy key, the PAC URL wins when both are present. She should note one risk: when the PAC file can't be fetched, the app connects directly.